**So my coding agent has the bash tool, and I planned for a small fixed overhead. Real runs burn far more than that. What's eating the tokens?**

The fixed part covers only the tool's definition. On the Claude API, that definition adds 325 input tokens on Claude 4.7 and later models and Claude Mythos Preview, or 244 on Claude 4.6 and earlier models, plus the per-model tool use system prompt.

Using the bash tool then consumes additional tokens from three places:

- Command output, both stdout and stderr
- Error messages
- Large file contents

A test run that prints a long log, a failing build's error text, or a command that dumps a big file all add tokens beyond the fixed definition cost.